After installing scvi-tools, a user can check which versions landed and whether a GPU is usable. Printing `scvi.__version__`, `sc.__version__` (scanpy imported as `sc`) and `torch.__version__` answers the first question, and `torch.cuda.is_available()` answers the second. If a GPU is present, `torch.cuda.get_device_name(0)` returns its name and `torch.cuda.get_device_properties(0).total_memory` its memory, which is divided by `1e9` to show GB. Anthropic's Bio-Research plugin gives these checks under "Verify Installation" in `environment_setup.md`.